A chief of staff ran one analysis of Claude usage across her entire company. Contract reviews, code and campaign copy all landed in the same results, and the groupings were too broad to suggest any next step.

Smart reports, the Claude Enterprise feature she used, are more useful when scoped to a functional team than to the whole organization. Sales, finance, marketing and engineering are typical scopes. Team-level reports produce clusters specific enough to act on, and they keep the analysis on spend and adoption: what kinds of tasks people do, which surfaces and connectors they use, and what it costs.

She can scope by group, or by department or cost center. When planning one report per team, she should remember that each organization can run up to 10 reports per month at no charge, counting queued and in-progress reports but not failed ones.